Three pages hold a researcher's crisis plan. The first tabulates anticipated crises by likelihood, impact, timeline and growth opportunity. The second takes each high-priority crisis and records what it is, how to fix it, how to upgrade the project while fixing it, an alternative path should the fix not work, and its position in the ensemble, or family, of possible projects. The third lists Resilience Rituals. This document is the Adversity Playbook, produced by the Adversity Response Planning skill in Anthropic's Bio-Research plugin.